The compliance-tracking skill of Anthropic's Operations plugin, published in the GitHub repository anthropics/knowledge-work-plugins, includes a table headed "Common Frameworks". It has five rows: SOC 2, ISO 27001, GDPR, HIPAA and PCI DSS. Each row gives the framework's focus and its key requirements, which Claude has as reference when helping a user track compliance or prepare for an audit.